The Claude Code version that a corporate launcher runs has to be one that Claude Desktop on 3P accepts. A corporate launcher is an organization's own program for starting Claude Code, and Code sessions on macOS and Linux devices and SSH hosts can go through it. When the version isn't accepted, the Code session doesn't start, and Claude Desktop shows a card about the problem. Two such cards are `Your organization's launcher started a different Claude Code version` and `Your organization's launcher didn't start Claude Code`.